Hannah reviews code for a museum's ticketing team. A new colleague has submitted a Go change that tries to ask Claude a question by passing the question text, the model and a number as three separate arguments to one function call. She wants to explain the correct shape in her review comment.

In the Anthropic SDK for Go, `client.Messages.New` takes two arguments. The first is a context, such as `context.TODO()` from Go's `context` package. The second is a struct of type `anthropic.MessageNewParams`, which carries the request's settings as fields. The SDK's getting-started example fills three of them, `MaxTokens`, `Messages` and `Model`:

```go
message, err := client.Messages.New(context.TODO(), anthropic.MessageNewParams{
	MaxTokens: 1024,
	Messages: []anthropic.MessageParam{
		anthropic.NewUserMessage(anthropic.NewTextBlock("Summarize today's tour schedule.")),
	},
	Model: anthropic.ModelClaudeOpus5_6,
})
```

Here `client` is the value returned by `anthropic.NewClient`.